**I'm new to Bitmovin and just found its connector for Claude. Which tools would I look at for encoding and for the documentation?**

For encoding, the Bitmovin connector for Claude lists a single tool, `encoding_ask_bitmovin_encoding`. For documentation it lists three, all starting with the prefix `general_docs_`:

```
general_docs_ask_bitmovin_docs
general_docs_fetch_docs_page
general_docs_search_bitmovin_sdk_examples
```

The verbs in those three names are ask, fetch and search, and they point at the Bitmovin docs, a docs page and Bitmovin SDK examples respectively. All four tools appear in the connector's listing in the Claude marketplace.